**Once I OK the first email in outreach-composer, the follow-ups go out automatically too, don't they?**

They don't. The outreach-composer skill in Anthropic's small-business plugin says, "Approval for message one is not approval for the sequence." Claude is told to confirm the follow-ups separately, or to set them to draft so that the owner releases each one.

The skill calls sending email under the owner's name its highest-consequence action. It tells Claude never to send without an explicit yes for that specific batch. Before asking for that yes, Claude is to state exactly what will happen: how many messages, to whom, on what schedule, and from which account.